Twelve months of always-hot retention, searchable in under a second, is the headline claim made by one observability data platform listed in the Claude marketplace. The company adds that there is no rehydration step and no wait on archives, and that the platform was built for petabyte scale. That platform is Bronto, and these performance and retention claims are Bronto's statements about itself, made in the listing for its Claude connector.